**Anthropic's directory: who can use a published plugin**

Anthropic's directory is where people find and add published Claude plugins. An author publishes by submitting the plugin from the developer portal at https://claude.ai/directory/manage. People on Free, Pro, Max, Ultra, Team and Enterprise plans can then find the plugin and add it on claude.ai. Adding it in Cowork and using it in Claude Code are for paid plans, so a person on the Free plan gets the plugin on claude.ai only.